**The `updates` array of `org_external_storage_updated`**

`org_external_storage_updated` is the Claude Compliance API activity for an update to External Storage, a bucket that an organization owns and registered. Its optional `updates` array lists the fields the update set, including any that were set to the value they already had. Each entry's `type` is `"display_name"` or `"unspecified"`. The optional `current_value` is absent when the field has no value after the update, and the optional `previous_value` is absent when it had no value before. The activity is returned by `GET /v1/compliance/activities`.